Spending can go beyond a repository's monthly limit for one feature while the other feature holds back when the remainder is too small. The one that can pass its limit first, and then pauses or stops, is PR Steward. The one that skips paid reviews as soon as the amount left won't cover one is Claude Code Review. An Owner configures the two repository limits separately.